An investor pitch deck may need to be built or may already exist and need revising, and a plugin in the Claude marketplace lists a single skill for both cases. Per the listing for Presentations & Slides Design - Automations.app, the skill gives the deck a coherent proposition and covers evidence, market, business model and milestones, plus a precise ask. Its name is pitch-deck-story.